A sportswear brand maintains an internal index of the design files that its teams upload to Claude. Each file already carries a label such as "Draft collection" from the company's Microsoft tooling, and a developer has been matching file names against a separate export to fill in that column.

The Compliance API can supply the labels directly. On December 9, 2026, its Activity Feed began showing the Microsoft Purview sensitivity labels, also called MIP labels, of files that members upload to a chat or project. The file metadata and chat messages endpoints also became able to return labels, for files in chats.

For an index that spans both places, the Activity Feed covers chat and project uploads, and the two endpoints help with chat files. Labels were in beta for Claude Enterprise organizations.